To learn how to set up Google Cloud's Vertex AI for Claude, send a request, and hold a conversation over several turns, a developer can start with the first part of Claude Academy's "Claude on Google Cloud" course. The same part teaches system prompts, temperature, streaming responses, control over model output and structured data, after an introduction to API access. This module is named "Accessing Claude with the API".